**Q: Could a Claude Managed Agents workflow keep revising a draft until a reviewer agent is satisfied, with some cap on the attempts?**

Yes. In Claude Managed Agents (beta), a workflow is a program that an agent writes to run other agents, and its work can be split into phases, which are named stages. Inside a phase, the program can repeat work, and it can choose its next step from what an agent returned. Your case is a direct fit: the program can have a draft revised until a review passes or until a set number of rounds is used up. The reviewer's result goes back to the program, which then determines whether another revision follows.